Get Bundle Plugins, a beta Claude API endpoint, can be called from the shell with curl to list the Plugin identifiers that a Claude Tag Bundle holds. The command needs the Bundle's `capp_` identifier in `$BUNDLE_ID` and an API key in `$ANTHROPIC_API_KEY`, and it sends three headers:

```bash
curl https://api.anthropic.com/v1/organizations/claude_tag/bundles/$BUNDLE_ID/plugins \
    -H 'anthropic-version: 2026-10-21' \
    -H 'anthropic-beta: experimental-claude-tag-2026-10-21' \
    -H "Authorization: Bearer $ANTHROPIC_API_KEY"
```